# How to Get Images and Positioned Text from a PDF with poppler-utils

poppler-utils is a set of command-line PDF tools. The advanced reference for Anthropic's pdf skill (skills/pdf/REFERENCE.md in anthropics/skills) covers three of them: `pdftoppm`, `pdfimages` and `pdftotext`.

**Turn whole pages into pictures.** Use `pdftoppm`. The `-r` option sets the resolution, and `-f` and `-l` set the first and last page to convert. The first command below produces PNGs at resolution 300. The second converts only pages 1 through 3 at a high resolution of 600. The third produces JPEGs with the quality set to 85.

```bash
pdftoppm -png -r 300 document.pdf output_prefix
pdftoppm -png -r 600 -f 1 -l 3 document.pdf high_res_pages
pdftoppm -jpeg -jpegopt quality=85 -r 200 document.pdf jpeg_output
```

**Work with pictures already embedded in the file.** Use `pdfimages`. Passing `-list` prints information about the images and extracts nothing. Passing `-all` extracts them in their original format. REFERENCE.md gives the `-j -p` form for extracting all embedded images with metadata.

```bash
pdfimages -list document.pdf
pdfimages -all document.pdf images/img
pdfimages -j -p document.pdf page_images
```

**Capture text along with its position.** Use `pdftotext` with `-bbox-layout`. The result is an XML file holding precise bounding-box coordinates for each text element, which REFERENCE.md considers essential for structured data.

```bash
pdftotext -bbox-layout document.pdf output.xml
```